**We don't export traces. Do I still have to touch the header allowlist on our MCP server for self-hosted Claude Managed Agents 0.20.0?**

The `tracestate` change is tied to trace export, so it applies to you only if you turn that on. When a 0.20.0 server exports traces, it forwards the caller's `tracestate` header along with `traceparent`, which differs from 0.18.0.

Should you enable trace export later, allow `tracestate` on every MCP server or model gateway that rejects unknown headers. An allowlist that contains only `traceparent` isn't enough on 0.20.0. The step is aimed at services that are strict about headers, so start by finding out which of your MCP servers and gateways refuse headers that they don't recognize.